**Streaming by body field or by endpoint**

Switching a Claude call from a complete response to a streamed one means a different edit on each Google Cloud offering. Where the edit is in the URL, because streaming has an endpoint of its own (`:streamRawPredict`), you are on Claude Models on Google Cloud (Google managed). Where the edit is in the request body, by adding `"stream": true`, you are on Claude Models on Google Cloud (Anthropic managed).